**Worked example: a missing key, then a click in the audio**

Suppose a developer on macOS is trying the ElevenLabs <> Claude voice assistant from Anthropic's `claude-cookbooks` repository. She prepares the environment from the cookbook's directory:

```bash
cd /path/to/claude-cookbooks/third_party/ElevenLabs
python -m venv venv
source venv/bin/activate
pip install -r requirements.txt
```

On Windows the activation command would be `venv\Scripts\activate`. In either case the install runs with the venv activated.

Her first attempt to run the assistant stops with `AssertionError: ANTHROPIC_API_KEY is not set`. The companion error is `AssertionError: ELEVENLABS_API_KEY is not set`, and the cookbook gives one checklist for both. The first check is whether `.env.example` was copied to `.env`. She had skipped that step, so she runs:

```bash
cp .env.example .env
```

Next she edits `.env`, setting `ANTHROPIC_API_KEY` to a key from console.anthropic.com/settings/keys and `ELEVENLABS_API_KEY` to one from elevenlabs.io/app/developers/api-keys. She finishes the checklist by looking for typos or extra spaces in both values and confirming that the ElevenLabs key has the required permissions.

The assistant now answers aloud, though she hears a brief click while the console shows no error. That combination matches the script's design. When a streamed MP3 chunk cannot be decoded, a try-except pattern in the audio decoding logic skips it, which suppresses console errors but may leave a brief gap that sounds like a pop or click. According to the cookbook, such pops are usually imperceptible or minor, audio playback carries on normally, the WebSocket connection stays stable, and no functionality is lost.